**We're about to bump the Zoom Video SDK in our Mac app. My plan is to leave our signing setup alone within a release and recheck entitlements once the new SDK is in. Is that sensible?**

Yes, that plan matches the advice in the macOS Video SDK versioning reference of the partner-built Zoom plugin for Claude (anthropics/knowledge-work-plugins repository). Its compatibility notes say to keep two things stable per release: the desktop framework integration and the signing settings. After an upgrade of the Zoom Video SDK for macOS, it says to revalidate two things as well: the framework linkage and the app entitlements. Your plan covers signing and entitlements, so add the other half. Hold the way you integrate the framework steady for the release, and confirm the framework linkage again once the upgrade is done.